**Customers on the old `org:billing_attribution` scope: what cuts off billing for them?**

Two events do, for a customer who approved only that deprecated scope in Claude Platform Linked billing (beta):

* The customer's connection to your OAuth app ends.
* You turn off operator-only authentication for the app.

The second follows from how these customers are billed. They have no token of their own, so your back end bills them only as the app's operator service account. With operator-only authentication turned off, only customers' own access tokens can bill, which leaves no way to bill this group. Before turning it off, give them their own tokens: enable `billing:attribution` and **Offline access**, make sure the app has a default workspace, and have them approve again with `billing:attribution offline_access`.